**First things to check when nobody can install**

An IT administrator at a design agency published a catalog of Claude Code plugins yesterday, and this morning three designers report that installing fails. The catalog is a plugin marketplace, defined by `.claude-plugin/marketplace.json`. Two mistakes cause most failed installs from a new marketplace, so she checks those first.

The first is a relative `source` path written from the wrong directory. The path has to start at the marketplace root, the directory that contains `.claude-plugin/`, as in `"./plugins/my-first-plugin"`.

The second is a mismatch of names: the entry's `name` in `marketplace.json` differs from the `name` in the plugin's own `plugin.json`. The two should be the same.

She corrects the entry, runs `claude plugin validate ./my-marketplace`, and also installs the plugin on her own machine, because validation and installation catch different problems.